At a furniture manufacturer, the purchasing manager already has automated routines for repeat orders. They are no help when a supplier drops out and the next step depends on what she learns along the way. She asks whether AI agents would offer anything her existing automation does not.

Anthropic's guide "Building Effective AI Agents: Architecture Patterns and Implementation Frameworks" gives Anthropic's answer. It says that, for companies across industries, agents offer the potential for scaling operations "in ways current automation could never deliver." It names three such ways: open-ended problem-solving, dynamic decision-making, and "complex multistep processes where the path forward isn't predetermined." Her supplier problem resembles the third, since the sequence of steps cannot be fixed in advance. Anthropic frames this as potential, and the guide on claude.com also covers real-world use cases and a decision framework for matching an architecture pattern to a use case.